An HR director doubts that a single generic instruction can produce anything useful for her staff when the same wording is also used for buyers and shareholders. She expects four copies of the same advice.

The sample output in the Claude Cookbook notebook "Basic workflows" (December 19, 2024) addresses her doubt. Its parallelization example, written in Python, runs one shared prompt concurrently over four stakeholder groups. In the published output, each analysis was tailored to the concerns listed for its group, with prioritized impacts and recommended actions.

The Employees input listed "Job security worries", "Need new skills" and "Want clear direction". The resulting analysis covered Job Security Concerns, Skills Gap & Development, and Strategic Direction & Leadership, and recommended actions such as conducting a skills gap analysis and creating mentorship programs. To try it, she lists her staff's concerns in one input string. The notebook's implementations are samples, not production code.